AGRI is a cloud farm-management platform. According to the Claude marketplace listing for its connector, agri-mcp.tcit.cl, agricultural operations across Latin America use AGRI to centralize their costs, labor tasks, harvest, irrigation, warehouse and payroll in one place. The listing glosses labor tasks with the word faenas. Through the connector, Claude can work directly inside a user's AGRI environment.